**Q: Claude Sonnet 5.6 or Claude Haiku 5.5? I need to sort a huge stream of support tickets into categories, quickly.**

Claude Haiku 5.5 fits that job. It is meant for high-volume tasks where latency matters, and classification is one of its named use cases, alongside extraction and routing. Sorting tickets into categories, pulling an order number from each message, or deciding which queue a request goes to all fall in that group.

Claude Sonnet 5.6 is positioned differently: within the current Claude lineup it offers the best combination of speed and intelligence. Consider it when you want that balance rather than a model aimed specifically at volume and low latency. For a large ticket-labeling pipeline, start with Haiku 5.5.